"Add member" is the button in Organization settings > Members that begins an email invitation to a Claude Team or Enterprise organization. Admins and above can use it. After clicking it, the admin types the person's email address, which must be on one of the organization's allowed email domains, picks a seat type, sets the role and permissions, and finishes with "Add members." For several invitees, "Bulk add" accepts a list of addresses separated by commas or new lines.